No key needs to have leaked for key revocation to be required. On a research preview MCP tunnel in Claude Enterprise with a **Beta token** or the banner "Use connect tokens for this tunnel," a possibly exposed cluster, host or Owner's account leads to the same action as a possibly exposed key: an Owner revokes every active Tunnels API key. The control for this sits on the **Tunnels** page, under **Tunnels API**, and is named **Manage keys**.